**One check to make before clicking**

A colleague created an encryption key for a car-wash booking assistant, left for vacation, and handed over a note saying only "key is ready." The developer picking up the work wants to avoid a failed first attempt at connecting it.

For customer-managed encryption keys (CMEK), Anthropic checks the key when the customer clicks **Verify**, a button labeled **Add** on Claude Enterprise. A key that doesn't carry the Anthropic organization ID fails that check.

Before clicking, the developer opens the key in its key management service (KMS) and looks for the ID. Depending on the KMS, it sits in a key policy condition, a label or a tag. If the assistant runs on Claude Platform on AWS, the key policy names the AWS account instead of the organization ID, so that is the value to look for.